**`cache_control` or `caching`: which one do I use with the advisor tool?**

*Beginner here. I see both names and can't tell if they're alternatives.*

They control two independent layers of prompt caching in the advisor tool (beta, Messages API).

`cache_control` belongs to executor-side caching, for the main model doing the task. An `advisor_tool_result` block is cacheable like any other content block, so a breakpoint placed after it hits in a later request.

`caching` turns on advisor-side caching, for the transcript the advisor model reads across calls in one conversation. It sits on the tool definition, shown here in Python:

```python
tools = [
    {
        "type": "advisor_20260301",
        "name": "advisor",
        "model": "claude-opus-5-6",
        "caching": {"type": "ephemeral", "ttl": "5m"},
    }
]
```

Advisor-side caching breaks even at roughly three advisor calls per conversation.